Developers who want intelligent C and C++ code assistance inside Claude Code can get it from the official LLVM/Clang language server, which is called clangd. The piece that connects that server to Claude Code is a plugin, and the Claude plugin marketplace carries it under the name Clangd LSP. Its page is claude.com/marketplace/plugins/clangd-lsp, where the listing also notes that clangd itself must be present on the system.